**Bedrock model ID for Claude Haiku 5.5?**

That depends on which Amazon Bedrock endpoint you call, because the two name the model differently.

| Endpoint | Claude Haiku 4.5 | Claude Haiku 5.5 |
| --- | --- | --- |
| `bedrock-runtime` | `global.anthropic.claude-haiku-4-5-20251001-v1:0` | `global.anthropic.claude-haiku-5-5` |
| `bedrock-mantle` | `anthropic.claude-haiku-4-5` | `anthropic.claude-haiku-5-5` |

Notice that the new `bedrock-runtime` ID has neither the date nor the `-v1:0` ending, so changing the version digits alone won't produce it. On `bedrock-runtime`, both Claude Haiku 4.5 and Claude Haiku 5.5 also accept a regional prefix where `global.` appears. AWS's model card for Claude Haiku 5.5 lists the regions in which each endpoint serves the model.